**Exploring an unfamiliar company or sector with Claude**

An analyst new to a company or sector may not know what data exists until work begins. Starting with retrieval solves this, because gaps surface before they reach the conclusions. For a cloud growth comparison, the analyst would have Claude fetch and display Amazon's segment revenue for the last 8 quarters, next compute the AWS growth rate, and last set it against Azure's growth for that period. Each request rests on the one before, which is why the method is called building incrementally.